**Q: IDs for the prior Opus, Sonnet and Haiku on the Claude API? Want to compare outputs against the current ones.**

A: One generation back in each family:

- **Opus:** Claude Opus 5.5, `claude-opus-5-5`. The current model is Claude Opus 5.6 (`claude-opus-5-6`).
- **Sonnet:** Claude Sonnet 5.5, `claude-sonnet-5-5`. The current model is Claude Sonnet 5.6 (`claude-sonnet-5-6`).
- **Haiku:** Claude Haiku 4.5, `claude-haiku-4-5-20251001`. The current model is Claude Haiku 5.5 (`claude-haiku-5-5`).

Haiku is the one that trips people up. Its previous model is numbered 4.5, not 5.5, because Claude Haiku 5.5 is the current Haiku. Its ID also ends in a date suffix, `20251001`, which the previous Opus and Sonnet IDs don't have. Pass the ID as the `model` value of the Messages API request.